Getting access for an internal organization means a conversation with the account team when a company also has a separate organization for customers. Opening Anthropic's Verification Portal from the internal side is not the way to do it, and the application itself is submitted from the customer-serving organization. This arrangement governs Enterprise Frontier Safeguards (EFS, in beta) on two platforms: Claude Models on Google Cloud (Anthropic managed) and Claude Platform on AWS.